**Model-scoped routing**

Model-scoped routing in the Claude apps gateway limits which upstreams (inference destinations in `gateway.yaml`) are tried for a model. It works two ways. A custom model `id`, meaning one that isn't a built-in Claude model, skips every upstream missing from its `upstream_model:` map, the map from upstream names to model IDs. An upstream that has a `models` list is tried only for the models on that list, and a `mantle` upstream must have such a list.